After hitting a reproducible bug, a mobile developer writes it up with `/feedback` in Claude Code and expects it to reach Anthropic. Instead a file is saved on her laptop. Her session uses `ANTHROPIC_BASE_URL` to reach the company's LLM gateway, with a gateway credential.

Behind a gateway, neither `ANTHROPIC_AUTH_TOKEN` nor a key that lacks the format of an Anthropic API key counts as an Anthropic credential. When Claude Code has no Anthropic credential, it doesn't send the report. It writes it to a local archive under `~/.claude/feedback-bundles/`.

The report still has to be delivered by hand. She can send that file to her Anthropic account representative or attach it to a support request.